saving-and-correcting, a skill in the Dazzer plugin on the Claude plugin marketplace, describes how a record in the Dazzer memory is saved and changed. Its rules are one live answer per claim, a correction that replaces rather than duplicates, and subjects that only gather. Under this skill, every fact carries a quoted source and its connections. The memory itself is read and saved to by a person and their team's AI tools.